A front-end developer named Yuki is building an internal tool where designers describe a style change and an agent rewrites the CSS. Designers keep asking for a way to put things back as they were. Her tool uses the TypeScript Claude Agent SDK, so file checkpointing fits: it tracks changes made through the Write, Edit, and NotebookEdit tools and lets her restore files later. She enables it in the options passed to `query()` from `@anthropic-ai/claude-agent-sdk`:

```typescript
import { query } from "@anthropic-ai/claude-agent-sdk";

const opts = {
  enableFileCheckpointing: true,
  permissionMode: "acceptEdits" as const,
  extraArgs: { "replay-user-messages": null }
};

const response = query({
  prompt: "Increase the button padding in styles.css",
  options: opts
});
```

The first option tracks changes for rewinding, the second auto-accepts edits, and the third makes user message UUIDs, the restore points, appear in the response stream. Subagent edits aren't tracked, except those from a skill with `context: fork` running in the foreground.